# How to Change One Region's Key or Bucket for Claude on Google Cloud's Agent Platform

A Google Cloud project can have encryption keys and storage buckets for Claude on Google Cloud's Agent Platform. The beta Organization API, which is part of the Claude API, offers one call to inspect them and another to modify them. The steps below change the setting for a single region without disturbing the others.

**1. Look at the current setup.** Call "Get Google-Managed Project Data Controls", putting the project's number in place of `{project_number}`:

```
GET /v1/organizations/providers/google/projects/{project_number}/data_controls
```

The result shows the project's keys and buckets, along with the status of each region.

**2. Decide what to change.** An update can alter the key or bucket set for a region. It can also turn a control on or off.

**3. Send only that change.** Call "Update Google-Managed Project Data Controls", which uses the same path with the POST method:

```
POST /v1/organizations/providers/google/projects/{project_number}/data_controls
```

There is no need to repeat the settings that should remain. Controls and regions missing from the request stay as they are, so a request that covers one region leaves every other region unchanged. Omitting a control does not switch it off.

**4. Read the controls again.** Repeating the GET call from step 1 returns the project's encryption keys, its storage buckets and the per-region status once more.